**Where READMEs go and how to group plugin files**

Someone opening a Claude Code plugin should find a README at the root that explains overall purpose and usage. Further READMEs give specific guidance in component directories and state usage and requirements in script directories. As for arrangement, commands, agents and skills on a shared subject such as testing are kept together, and the `scripts/` folder is split into subdirectories by purpose. Anthropic's plugin-structure skill lists these recommendations among its best practices for organization.